**Design note: a job that applies desired workspace limits**

Our provisioning job keeps a file of desired limits for each workspace and applies it through the Set Workspace Rate Limits endpoint of Claude Platform's Rate Limits API. The endpoint writes overrides, meaning workspace values that replace inherited organization values, for one rate limit group per call. It doesn't exist for Claude Platform on AWS.

**Check types before sending.** The job keeps an allowlist keyed on `group.type`. Batch groups (`batch`) get `requests_per_minute` alone, and `web_search` groups get `tool_uses_per_second` alone. For a `model_group` we permit `requests_per_minute`, `tokens_per_minute`, `tokens_per_day`, `input_tokens_per_minute`, `input_tokens_per_minute_cache_aware` and `output_tokens_per_minute`. The fast mode types, `fast_otpm` for output tokens per minute and `fast_itpmca` for cache-aware input tokens per minute, are allowed on a model group only when the list endpoints display them for our organization.

**Classify failures.** A 400 signals an invalid request or an archived workspace. A 404 signals an unknown workspace or a group the workspace can't use. The job reports both to an operator. An invalid entry rejects the full request with nothing changed, because the API validates everything up front.

**Don't assume atomic writes.** A request that passes validation is applied entry by entry. An error on the third entry leaves the first two in effect.

**Retry by resending.** Entries carry absolute values or clears, so the identical request can safely go out again. The risk is concurrent editing. An administrator can open the Claude Console's Rate limits page, choose the workspace under **Workspace** and click **Edit** next to a model. Our resend would replace that edit for any limiter type it names, so each request names only the types the job owns.